**Anthropic-managed git**

Anthropic-managed git is the git access that claude.ai sets up for a Claude Code session. It applies on runners started with either of these:

```
--use-anthropic-git-proxy
```

```
CLAUDE_RUNNER_USE_GIT_PROXY=1
```

In such a session, the self-hosted Agent Proxy relays GitHub traffic to Anthropic, and Anthropic makes each request using the session's Anthropic-managed git access. The relay works for `git`, `gh`, and any other program in the session that trusts the proxy's interception CA, the certificate authority that lets the proxy decrypt requests.